A user working in a Code session in Claude Desktop may be asked to approve a shell command even though the command is sandboxed, meaning confined by network or filesystem limits. Many sandboxed commands behave this way, because Claude Code sends them through its regular permission flow, which asks the user first. The session modes in which this happens are Manual and Accept edits, with `sandbox.autoAllowBashIfSandboxed` left at its default of off.